**Move one person first when adding a Claude for Government organization**

Before moving a whole group into an organization they have just added, Claude for Government administrators should move a single person and have that person try to start an import in Claude Desktop. Should the option be missing, the rest of the group waits while the agency's Anthropic representative is asked to enable it. The trial matters because added organizations don't always have the Claude for Government Web import enabled.